Friday afternoon, Sam wants a tidy screen. Six finished tasks are listed in Claude Code's agent view, the research-preview screen opened with `claude agents` for managing background sessions, and he is about to delete them all. One of them refactored a payments module, and those edits aren't committed yet.

He should commit first. That session edited files in its own git worktree, a separate working directory that Claude created for it. Deleting a session in agent view removes the worktree Claude created for that session, so changes need to be committed before the session is deleted.

Deletion is also not a complete disk cleanup. Some worktree directories stay on disk afterward, which can make `.claude/worktrees/` fill up. Sam can list leftover entries by running `git worktree list` in the project directory.